**Q: What does hooking ToolUniverse up to Claude actually get me?**

You give Claude a library of more than 600 vetted scientific tools. The ToolUniverse integration is built on MCP (the Model Context Protocol), and it is offered as a desktop extension in the Claude Desktop App. With those tools available, Claude can explore large hypothesis spaces, compare hypotheses that compete with one another, and iterate through fast-to-slow cycles of analysis. The library covers resources such as protein and genomic databases, chemical and drug databases, literature indexes, and prediction models like AlphaFold and ADMET-AI.